A neighbourhood newsletter tool fills its HTML templates from plain Python dictionaries. To feed it a Claude reply, the developer first turns the reply into JSON and then decodes that JSON again, only to end up with a dictionary.

The round trip is unnecessary. A message returned by the Anthropic Python SDK is a Pydantic model, a typed Python object, and its `to_dict()` method returns a plain dictionary in one step:

```python
import anthropic

client = anthropic.Anthropic()
message = client.messages.create(
    model="claude-opus-5-6",
    max_tokens=1024,
    messages=[{"role": "user", "content": "Write a headline about the street fair."}],
)
data = message.to_dict()
```

The variable `data` can go directly to the template code. The sibling method `message.to_json()` is for a different destination: it serializes the model as JSON. When the next step runs in Python and expects a `dict`, `to_dict()` is the call.